**Q: I'm filling in the privacy part of a protocol from the clinical-trial-protocol skill's FDA template, and I'm not sure how thorough to be about who gets to see study records. Is there a list to work from?**

A: Section 10.1.3, Confidentiality and Privacy, of FDA-Clinical-Protocol-Template.md (in Anthropic's anthropics/healthcare repository) asks you to describe who would have access to records, and it names these parties: the investigator and other study staff, the clinical monitor, funding institutions, representatives of the NIH Institute or Center (IC), the IND/IDE sponsor, representatives from the Institutional Review Board (IRB), regulatory agencies, and representatives of the pharmaceutical company supplying the product to be tested. It also suggests stating who has access to records, data and samples, and considering whether monitors or auditors outside the study investigators will need access.